**Q: With `write:plugins` on my key, I assume I can add or revoke people on a plugin that an employee shared? Which endpoint does that in the Claude Enterprise Plugins API?**

The shares resource has no such endpoint, because it is read-only. Its single call is:

```
GET /v1/organizations/plugins/{plugin_id}/shares
```

That request tells you who a member has shared their own plugin with. There is no `POST` or `DELETE` on this path, so the `write:plugins` scope gives you nothing extra here. As a `GET` endpoint it accepts an Enterprise Admin API key with `read:plugins`.

You may be thinking of installation settings, a different resource. Those can be set and removed through the API, and they control who can use an organization-owned plugin.